# What a Voice Reference Controls in Seedance 2.0 R2V

Seedance 2.0 R2V, the reference-to-video model available through the QuickDesign CLI, accepts a list called `audio_urls[]`. Each entry is an audio clip that serves as a reference for the voice character the model generates. On the command line the same input is the `--reference-audio` flag, which can be repeated. A call takes at most 3 audio references. Each must be mp3 or wav, run between 2 and 15 seconds, and be no larger than 15MB.

The QuickDesign skill's voice-continuity reference describes the parameter's scope narrowly. It locks the voice character across segments, meaning "timbre, pacing, accent feel". It does not decide what the speaker says. The words of each segment come from that segment's prompt, where they are written as quoted speech.

A reference clip also does not replace audio generation. The `--generate-audio` option must still be on, because the reference acts only as a character anchor and every segment produces its own dialogue audio.

These rules shape how a multi-segment video begins. In QuickDesign's voice-continuity workflow, the first segment is an ordinary Seedance R2V generation with native audio. Its script appears in the prompt as quoted speech, and `--generate-audio` stays at its default of on. The voice heard in that first clip becomes the one later segments match: its audio is extracted and passed to them as the reference, while their prompts supply new lines.